**The investigation skill in Anthropic's CI on-call setup**

The investigation skill guides the agents that triage incidents in Anthropic's Claude Tag on-call setup: the orchestrator, which coordinates, and the executors, which check individual dependencies. It comes with more detailed reference markdown files for each bug class. One example from Sachin Malhotra's August 18, 2026 article is a 617-line investigation skill for shadow divergence bugs. He built it by troubleshooting with Claude turn by turn during an incident and then having Claude create the file from that experience.